The chatbot inside a bookstore chain's mobile app already talks to Claude, so its developer assumes the same secret can also handle an internal chore: reading who belongs to the company's claude.ai organization and pulling activity records into a weekly summary.

That secret is a Developer API key, the kind that works with APIs that call Claude, such as Messages. Managing and reporting on an organization takes a different credential. The bookstore's organization is managed in claude.ai, which makes it a Claude Enterprise organization, and there the credential is an Enterprise Admin API key. The Admin API takes it, the Compliance API takes it, and so does every other API listed on the Enterprise Admin API key scopes page.

The key reaches whatever its scopes allow, so the developer requests scopes for both chores. The chatbot keeps its Developer API key, since an Admin API key can't call Claude.